A developer at a chain of climbing gyms pastes an organization ID into a script that reads Claude settings, gets a not-found reply, and wonders whether it was a typo or a permissions problem.

The reply cannot say. In the Claude Compliance API, `GET /v1/compliance/organizations/{organization_id}/settings` returns a 404 `not_found_error` like this:

```text
organization `91012d09-e48b-438e-a489-1bebfd8fa6f9` not found in this organization's hierarchy
```

The same body covers an organization outside the key's coverage, a value that is not a valid UUID, and a parent organization for which the settings endpoint is not enabled. This is intentional, so that the 404 never reveals whether an organization exists.

Diagnosis works by elimination. Check the ID against List organizations. If an ID confirmed there still yields 404, the endpoint is not enabled for the parent organization, and the next step is to contact your Anthropic representative.